**We're writing our own registry of MCP servers. Is there a standard API shape to follow so that host apps don't need a custom integration for us?**

Yes. Besides its public REST API, the official MCP Registry (currently in preview) defines an OpenAPI spec. Other MCP registries can implement that spec to give MCP host applications a standardized interface.

Many downstream aggregators, such as MCP server marketplaces, are expected to implement it. Private MCP registries can do so too, and the benefit for them is existing host application support. You'll find the spec in the modelcontextprotocol/registry repository on GitHub.